Four Opus versions (Claude Opus 4.8, 5, 5.5, and 5.6), three Sonnet versions (Claude Sonnet 5, 5.5, and 5.6), three Fable versions (Claude Fable 5, 5.1, and 5.2), two Mythos versions (Claude Mythos 5.1 and 5.2), and Claude Haiku 5.5 add up to 13 models. Each supports the browser use tool, the Messages API toolset that has Claude navigate pages in a browser the developer's application operates. The platform that lists this combination is Amazon Bedrock (bedrock-runtime).